A clinical advisor reviewing an early design programme asks whether the software can tell her if patients' immune systems will react against the candidate proteins.

According to the binder-gauntlet back-tests page in Anthropic's anthropics/life-sciences repository, immunogenicity splits into two kinds of factor. The computable part, T-cell epitope content and aggregation, is not computed on that page. The decisive parts, namely impurities, route of administration, target biology and pre-existing antibodies, are not computable at all.

The reference panel reflects this. It notes that the failures and safety cases it could include failed for reasons no sequence descriptor measures, among them pre-existing antibodies to a single-chain Fv framework and an intravitreal route. The advisor should therefore read a design that falls inside every descriptor range as having no immunogenicity assessment yet, since the comparison makes none.